**Q: So the Thomson Reuters CTO's pitch for Cowork is basically that it replaces the people doing the work?**

That isn't how Joel Hron framed it. Asked by Anthropic whether teams had stopped doing tasks manually since adopting Cowork, Anthropic's agentic product for non-technical knowledge work, the Thomson Reuters CTO replied, "We think about this less as a replacement and more as a shift in where humans spend judgment." Describing teams that begin from a reviewable draft instead of stitching spreadsheets and comments together by hand, he said, "The human role does not disappear. It moves up the stack." He also spelled out what remains: "The human role becomes validation, refinement, and decision-making. Not repetitive rework."